# Design Review: A Proposed Claude Agent for Weekly Sales Reports

**Proposal under review:** Give Claude tools for reading sales figures and writing documents, then let it plan how to produce each weekly report. This is an agent design, meaning that Claude receives basic tools and forms its own plan.

**Reviewer's verdict:** Please rebuild this as a workflow, which is a predefined series of calls to Claude.

**Comment 1, on reliability.** Agents have a lower successful task completion rate than workflows. The report has the same shape every week, so we would be accepting that lower rate without needing the freedom that an agent brings.

**Comment 2, on structure.** The job divides cleanly, and breaking a large task into much smaller, more specific subtasks is the key to workflow design. I suggest one call to Claude that summarizes the figures by region, one that identifies the largest changes from the previous week, and one that writes the report from those results.

**Comment 3, on testing.** With the three-call design we know each exact step, which makes a workflow far easier to evaluate and test. Execution is also more predictable and reliable.

**Comment 4, on priorities.** The proposal describes the agent as an exciting thing to build, and technically it is. Our job as engineers is first to solve the problem reliably, and the sales team wants a report that arrives correctly, whatever the architecture. The general guidance for Claude applications is to use workflows where possible and to resort to agents only when they are truly required. Nothing in this proposal requires one.